**Worked example: hosting a nightly report agent**

A team wants a Claude agent to produce a report every night for its own use. A cron job will start it, and nobody will chat with it. The reasoning below applies the guidance in the Claude Cookbook's hosting notebook (May 22, 2026), which works with the Claude Agent SDK for Python.

*Is this a case for Claude Managed Agents?* Managed Agents is the first thing to examine when building a customer-facing chat product, since it supplies hosting, sessions and a UI ready-made. This team has no customers in the loop and needs no chat UI.

*Does the Claude Agent SDK fit?* Yes. The SDK is the right pick when programmatic control is needed, which covers batch and job-shaped agents, internal tools, agents embedded in your own backend, and regulated environments that require owning the infrastructure. A nightly report is job-shaped and is also an internal tool.

*Which host?* Docker on the team's machine or a single VM is the first of the notebook's three tiers. It suits the dev loop, internal tools and single-tenant use, which describes this project.

*Is a server needed?* No. The job takes input, produces output and stops, so an ephemeral container is enough. Such a container runs the agent once on a prompt from an environment variable, prints the answer and exits, keeping no sessions or state. With the notebook's `research-agent` image built, the nightly command has this form:

```bash
docker run --rm --env-file hosting/.env \
  -e PROMPT='Summarize recent news about AI agents.' \
  research-agent
```

Invoice processing, batch translation and one-off analysis would lead to the same ephemeral design.